"Allow local MCP servers" is a setting that affects Claude Code in organizations managed in Anthropic's Enterprise Admin Console. Claude Code 2.1.335 (December 3, 2026) changed its effect: when the setting is off, Claude Code stops local MCP servers. There is one exception, since servers that an admin's allowlist names are not stopped.